Olu has negotiated data terms for years, and his limits live mostly in his head. He is tempted to rush through the setup questions about them and fix any mistakes later.

Part 2 of the cold-start interview in the privacy-legal plugin (Anthropic's claude-for-legal repository) takes 3-4 minutes and captures negotiating positions for a DPA, or data processing agreement. The skill observes that most privacy teams have DPA positions but rarely write them down.

Accuracy matters because the answers feed `/dpa-review`, which redlines every inbound DPA against the team's standards, fallbacks and never-accepts. The skill's warning is direct: "Wrong positions here = wrong redlines every time." An answer that Olu gets wrong during those few minutes would carry into each later review.